A sales manager sends a question to three different lawyers because she doesn't know whose job it is, then has no idea whether anyone is working on it. The legal department, meanwhile, keeps answering the same routine questions.

Claude for legal teams offers a legal artifact, a ready-made editable template, that gives every question to Legal one front door. The legal team adds its approved guidance and a record of who covers what. Colleagues like the sales manager ask in plain words. Routine questions get an answer straight away, and everything else reaches the right lawyer. Each routed request carries a status that can be tracked, with four values: on time, at risk, late, or waiting on the requester.